# Code review: limiting repository settings on a Claude Code self-hosted runner

This change configures a runner, the process that executes Claude Code cloud sessions in a self-hosted environment (public beta on Team and Enterprise plans). Unrelated flags are omitted.

```bash
claude self-hosted-runner \
  --trust-workspace false \
  --exec-path /opt/runner/wrapper.sh \
  --server-auto-mode-lists no-allow \
  --start-dir acme/web=services/api
```

**`--trust-workspace false`.** Left at its default of on, the runner honors a repository's `permissions.allow` and `additionalDirectories`. With `false` it ignores both. It also ignores the repository's hooks on v2.1.319 or later, and its `model` and access-granting `sandbox.*` keys, such as `sandbox.network.allowedDomains`, on v2.1.339 or later. Please confirm the installed version. The variable form is `SELF_HOSTED_RUNNER_TRUST_WORKSPACE`.

**The wrapper.** `--exec-path` spawns a wrapper script for each session. That script must pass on `CLAUDE_CODE_IGNORE_PERSISTED_TRUST`, or it can undo `false`. A runner `command` hook carries the same obligation.

**Missing settings.** Whatever sessions still need must move to `settings.json` in the host config directory, and entries in `additionalDirectories` there must be absolute paths.

**`--server-auto-mode-lists no-allow`.** This flag (`SELF_HOSTED_RUNNER_SERVER_AUTO_MODE_LISTS`, v2.1.295 or later) selects which auto mode classifier rule lists sent by the control plane may reach a session. `no-allow` is already the default: it applies `environment` and `soft_deny` and withholds `allow`. An `environment` entry can still loosen the classifier. The other values are `all` and `none`; `none` rules out every loosening from these lists but also drops the `soft_deny` restrictions. A typo here stops the runner at startup.

**`--start-dir`.** Claude begins work in `services/api` when `acme/web` is the session's first repository. Settings, hooks and MCP servers load exactly as they would without the flag. It needs v2.1.330 or later, is repeatable, and takes comma-separated entries in `SELF_HOSTED_RUNNER_START_DIR`.